Last week a high school coach had Claude put together a one-page practice plan, and now he cannot remember which chat it was in. He also wants to make a new parent letter without hunting for the right starting point.

Both needs are met by the Artifacts tab in Claude. An artifact is anything Claude makes for a user, such as a document, deck or design, and everything a user has made is saved in that tab. The coach's practice plan is there, whichever conversation produced it.

For the letter he has two routes. He can ask for it in any conversation with Claude, with no special chat required, or he can start from the Artifacts tab directly. Either way, the finished letter is saved in the tab alongside the plan.